**Is there a short checklist for handling non-English content with Claude?**

Three practices cover it. First, provide clear language context: state the input and output languages you want, even though Claude can detect the target language automatically. Second, use native scripts, which means submitting text in the writing system of its language rather than in transliteration. Third, consider cultural context, since communicating effectively often takes cultural and regional awareness beyond pure translation. Anthropic's general prompt engineering guidance applies to multilingual prompts as well and further improves output quality. These practices are relevant whichever Claude model you call, such as Claude Sonnet 5.6 or Claude Haiku 5.5, because multilingual support is available on every model.